A genealogy service's research assistant on the Claude API searches archives with an async tool, whose result can appear much later in the conversation than its call. To save effort, the developer appended finished searches to the system prompt, reasoning that the company's own search tool could be trusted.

Two changes are needed. First, all tool output counts as untrusted, because it can carry text from outside the developer's control, such as comments on a fetched family tree page. That covers a call's first result, a late result that arrives afterward, and the output of every other tool while a call is running.

Second, tool output belongs inside `tool_result` blocks rather than `system` prompts or plain user `text` blocks. These practices lower the risk of prompt injection but don't remove it, so risky steps such as charging for record copies still need checks in code.